**A teammate left, and I removed their IAM role. That kills the Managed Agents sessions they started on Claude Models on Google Cloud (Anthropic managed), doesn't it?**

It doesn't. Managed Agents works on this platform through its SDK client (in beta; `AnthropicGoogleCloud` in Python, for example), but the access check happens at creation time. When a session or a deployment is created, the creator's access is verified. No such check takes place while it runs. Revoking your teammate's access therefore leaves their running sessions going, and any deployment that they created carries on with its scheduled runs. You have to stop each one explicitly. A running session stops when you send it a `user.interrupt` event by itself, and a deployment stops when you pause or archive it.